Warnings about large tool results, always-on context, workflows and max effort started appearing in Claude Code's `/usage` command with version 2.1.299, released October 14, 2026. That release also let people choose the starting settings of new sessions from agent view through `/effort` and `/fast`. Entering either of those, or `/model`, with no argument in agent view brings up a picker.